Setting `max_tokens` to `0`, as a Claude API prompt cache pre-warm does, is incompatible with a specific list of options. The API returns an `invalid_request_error` when `max_tokens: 0` appears with any of these:

- `stream: true`
- `thinking.type: "enabled"` (extended thinking)
- `output_config.format`
- `tool_choice` of `{"type":"tool"}` or `{"type":"any"}`
- placement inside a Message Batches request

Adaptive thinking and an `effort` value under `output_config` are absent from the list and belong in the pre-warm when real traffic sends them.